Three rewrites of the system prompt have not helped: a fleet-maintenance agent on Claude Fable 5.1 still looks mute while it cross-checks service records and parts stock. Its developer is about to add a fourth plea for narration.

The request settings deserve a look first. Claude Fable 5.1 returns its brief between-tool-call notes as progress-update `thinking` blocks, and `thinking.display` decides whether they contain text. The default value is `"omitted"`, under which those blocks come back empty. The agent may have been writing updates all along that never reached a mechanic's screen. Switch `display` to `"updates"` (beta, with the `thinking-display-updates-2026-08-18` header) or to `"summarized"`, then show the non-empty blocks. Prompt changes come after this check, if the agent still says too little.